Automated jobs have no person present to finish a browser sign-in. The interactive `ant auth login` flow of the `ant` CLI for the Claude API is intended for work on one's own machine, and even its `--no-browser` variant needs someone to paste a code back into the terminal. When `ant` runs in CI, on a server or inside a container, the non-interactive method to use is Workload Identity Federation.